**Code Review: A Document Reader Tool for an MCP Server (Python SDK version 1)**

The submitted change adds a tool to a Model Context Protocol (MCP) server. `mcp` is the server's `FastMCP` instance, and `docs` is a dictionary of document IDs and their content.

```python
@mcp.tool(
    name="read_doc_contents",
    description="Read the contents of a document and return it as a string."
)
def read_document(doc_id: str):
    return docs[doc_id]
```

**Naming: no change needed.** One reviewer asked whether the function must be renamed to `read_doc_contents`. It does not. The MCP Python SDK takes the tool's name from the decorator, and that name can differ from the Python function name, so `read_document` can stay.

**Argument description: please add.** The parameter `doc_id` has a type hint but no explanation. Import `Field` from Pydantic and describe the argument. That description exists to help Claude understand what the parameter expects, in this case a document's ID.

**Missing documents: please handle.** Nothing checks whether the ID exists. Error handling in this SDK works with normal Python exceptions, so a membership check followed by a `ValueError` is enough, and the message can name the ID that was not found.

The revised version:

```python
from pydantic import Field

@mcp.tool(
    name="read_doc_contents",
    description="Read the contents of a document and return it as a string."
)
def read_document(
    doc_id: str = Field(description="Id of the document to read")
):
    if doc_id not in docs:
        raise ValueError(f"Doc with id {doc_id} not found")

    return docs[doc_id]
```

With both changes, a known ID returns the document's content and an unknown ID raises a `ValueError` such as "Doc with id notes.txt not found".